Whether a Python program is synchronous or asynchronous decides which client class it imports from the Anthropic Python SDK, while the request itself keeps its shape. Both styles pass `model`, `max_tokens` and `messages` to `client.messages.create(...)`. Code that puts `await` on the call, wraps it in `async def main()` and launches it with `asyncio.run(main())` uses `AsyncAnthropic`. Ordinary synchronous code, shown here calling `claude-opus-5-6`, uses `Anthropic`.

```python
from anthropic import Anthropic

client = Anthropic()

message = client.messages.create(
    max_tokens=1024,
    messages=[{"role": "user", "content": "Suggest a name for a cat."}],
    model="claude-opus-5-6",
)
print(message.content)
```